Midway through a long chat on Claude Sonnet 5.6, a systems administrator saw a notice appear, and the next response carried another model's name. Ten messages later, on an unrelated topic, the chat was still on that other model.

This is how automatic model switching behaves on Claude Sonnet 5.6 and Claude Sonnet 5.5, where it is active by default in the Claude apps. When a safety check flags a request and it falls back, Claude re-runs the request on another Sonnet model in the same conversation. For a switch in the main conversation, Claude shows a notice and labels the response with the model that answered.

The chat doesn't return to the original model when the subject changes. The model picker stays on the fallback model for the rest of the chat, so the administrator must reselect Sonnet 5.6 there if he wants it back.